**`workflows` enabled plus a session `budget`: the code pattern**

`"workflows": {"type": "enabled"}` inside a `multiagent_20261001` block turns on dynamic workflows (background runs of many agents) for a Claude Managed Agents (beta) agent. Each agent in a run consumes tokens, so the session is given a budget. In the Python SDK:

```python
agent = client.beta.agents.create(
    name="Report reviewer",
    model="claude-opus-5-6",
    system="For many reports, start a workflow run that reviews them in parallel.",
    multiagent={"type": "multiagent_20261001", "workflows": {"type": "enabled"}},
)

session = client.beta.sessions.create(
    agent=agent.id, environment_id=env.id,
    budget={"type": "limit", "max_list_cost": {"amount": "2500", "currency": "USD"}},
)
```

The amount is in cents, so `"2500"` is $25. Claude Code's `Workflow` tool is a separate thing that this setting does not touch.